**Why a path pattern disappeared after a Claude Tag update**

An item that vanishes from a domain entry after an edit was probably missing from the list that the edit sent. Domain entries are the allow and block entries of a Bundle in the Claude Tag API (beta, Claude Enterprise organizations only), and their updates overwrite each list they receive. To keep existing items, include them next to the new ones. Here, in Python, both patterns are sent in `match.path_patterns` so that `^/docs/` survives:

```python
client = anthropic.Anthropic()

domain = client.beta.organization.claude_tag.bundles.domains.update(
    "apr_01Tk7mWb4XcQ9dF2yLs8Vn3e",
    bundle_id="capp_011CZkZjLP1cWxj5EtMmdgbq",
    match={"path_patterns": ["^/docs/", "^/help/"]},
)
```